An architecture diagram for a museum audio-guide app is under review. Its author has drawn the Claude model and the team's Google Cloud Storage bucket inside one box, labeled with the bucket's region, on the assumption that picking a location for the bucket placed the model there too.

The diagram needs correcting. That bucket belongs to customer-owned storage, the part of Enterprise Frontier Safeguards (beta) on Claude Platform that keeps a workspace's Sealed Safety Data in your own cloud account. Its region settles one thing: where the cloud provider stores the bucket's objects. Where model inference runs is unaffected by it, and so is where Anthropic processes your data.

The region label therefore belongs on the bucket alone. If the team picks a region other than `us-east5`, from which Anthropic reads and writes the bucket, network transfer costs can be affected.